**Design note: what stands between Claude and a browser driver**

An application that uses `browser_toolset_20260801` through the Anthropic TypeScript SDK declares one `tools[]` entry and gains a family of member tools. Every call is a `tool_use` block that names the member in `name` and carries `'browser'` in `toolset_name`. The driver is the developer's class that performs these calls, and the SDK runs up to two developer-supplied checks before the driver sees one.

| Member called | First check | Second check |
|---|---|---|
| `navigate` | `urlPolicy` | `confirm` |
| `file_upload` | `filePolicy` | `confirm` |
| any other member | none | `confirm` |

The policies therefore come ahead of `confirm`, and `confirm` is the only check applied to every call.

For uploads, the file policy also decides which values continue. The `paths` and `document_ids` that it returns replace the ones the model sent, both for `confirm` and for the driver's `file_upload` method. Whatever `confirm` examines is thus the same set of files that the member receives.

The URL policy is supplied when the driver is constructed. In this sketch `MyBrowser` and `examplePolicy` are the developer's own, `backend` reaches the browser, and `messages` holds the conversation:

```ts
const browser = new MyBrowser(backend, { urlPolicy: examplePolicy(['example.com', 'iana.org']) });
try {
  const runner = new Anthropic().beta.messages.toolRunner({
    model: 'claude-sonnet-5-6',
    max_tokens: 1024,
    tools: [browser],
    messages,
  });
  for await (const message of runner) console.log(message);
} finally {
  await browser.close();
}
```

With this setup, each `navigate` request during the beta tool runner's loop meets the policy before it reaches `MyBrowser`.